**Recipe: one Python request that returns a cited Claude answer from saved results**

Use this recipe with the Claude Messages API when the text to cite exists before the call: it was pre-fetched by your search infrastructure, cached from a previous query, returned by an external search service, or written by hand for testing and development.

Import the two typed helpers from the Python SDK. `SearchResultBlockParam` builds a `search_result` block, the unit that Claude cites. `TextBlockParam` is used twice, for the text within a result and for the question.

```python
from anthropic.types import TextBlockParam, SearchResultBlockParam

client = Anthropic()

response = client.messages.create(
    model="claude-opus-5-6",
    max_tokens=1024,
    messages=[{
        "role": "user",
        "content": [
            SearchResultBlockParam(
                type="search_result",
                source="kb://library-loans",
                title="Loan periods",
                content=[TextBlockParam(type="text", text="Books are lent for three weeks.")],
                citations={"enabled": True},
            ),
            SearchResultBlockParam(
                type="search_result",
                source="kb://library-renewals",
                title="Renewals",
                content=[TextBlockParam(type="text", text="A loan can be renewed twice.")],
                citations={"enabled": True},
            ),
            TextBlockParam(type="text", text="How long can I keep a book, and can I renew it?"),
        ],
    }],
)
```

Both results and the question share a single `content` array, with the question placed last. Each result has its own `source`, `title`, `content` and citation setting. Keep `citations={"enabled": True}` on both, because the default is off and the setting must match across the request.

To display the reply, go through all `text` blocks in `response.content`. Some will be connecting phrases with no `citations` array, since only text that draws on a result has one. Where citations exist, expect an object with `type` (always `"search_result_location"`), `source`, `title`, `cited_text`, `search_result_index`, `start_block_index` and `end_block_index`.